**Python SDK, Claude Enterprise Plugins API: what's the delete call, and which field in the result identifies the plugin I removed?**

Call `client.organization.plugins.delete` with the plugin ID, using an Enterprise Admin API key that has the `write:plugins` scope:

```python
client = anthropic.Anthropic()

deleted_plugin = client.organization.plugins.delete("plugin_01Hq3vX8kZcN2mB7pR4tY9wL")

print(f"plugin_id: {deleted_plugin.plugin_id}")
```

The response is a small confirmation object rather than the full plugin:

```json
{
  "type": "plugin_deleted",
  "plugin_id": "plugin_01Hq3vX8kZcN2mB7pR4tY9wL",
  "id": "plugin_01Hq3vX8kZcN2mB7pR4tY9wL"
}
```

Both `plugin_id` and `id` carry the same plugin ID, so reading `deleted_plugin.plugin_id` tells you which plugin was removed. Check the ID before you run this, because the deletion is irreversible and takes all of the plugin's versions with it.